**Before leaving an eval to run alone**

A developer about to step away from a long eval pass on a Claude-powered app will not be watching if errors climb or latency worsens. A single case run beforehand shows how both compare with the baseline's profile, and any degradation is a reason to hold the round rather than spend it. Expensive passes get the same check even when attended. In the `/claude-api hillclimb` workflow, that one-case check is the canary.